Viewing and testing are the only two things that an API key can do with telemetry destinations under the rule Anthropic published in the Claude changelog on December 16, 2026. Creating a destination, editing it and removing it are all outside a key's reach. The restriction covers API keys in general and names one type explicitly: Admin API keys fall under it too. Modifying a destination instead requires the Console's OpenTelemetry settings, an admin sign-in to the ant CLI, or a service account's `org:admin` token.